Four values can serve as a plugin marketplace's default installation setting in a Claude Enterprise organization: `auto_install`, `available`, `not_available` and `required`. Setting a default is permanent in one respect, since it may later be switched to a different value but never taken away. The values make up the type `BetaPluginInstallationPreference`, and a request to the Plugins API's Update Plugin Marketplace endpoint in the Claude API passes the chosen one in the request body under the name `default_installation_preference`.